An engineer at a platform may need to locate a customer's storage bucket, use a workspace that is already linked a second time, or look over the files that go with setup. When the platform offers Enterprise Frontier Safeguards (EFS), Anthropic's program, to the companies it serves, those three jobs are related. Finding buckets, reusing a linked workspace and reviewing the setup files all fall under bucket lookup and setup for EFS customers.